**`/plugin` and the Installed tab**

Running `/plugin` at the Claude Code prompt lets you confirm that a mod has loaded. Press Tab until the **Installed** tab is selected, and the mod appears in the list there. The same tab is where you can turn the mod off. A mod is a Claude Code plugin whose entry file, the hooks module, has functions that run on events, and creating one takes v2.1.287 or later.